A board-game companion app answers rules questions, and every request to Claude Opus 5.5 starts with the same lengthy rulebook. The developer notices he is paying the full $4 per million input tokens for identical text again and again.

Prompt caching fits this pattern: the repeated prompt content is written to a cache and then read back at a lower price. On Claude Opus 5.5 (`claude-opus-5-5`) the rates per million tokens (MTok) are:

- 5-minute cache write: $5 / MTok
- 1-hour cache write: $8 / MTok
- Cache read: $0.20 / MTok

Writes cost more than ordinary input and reads cost far less, so the savings come from repeated reads of the rulebook. A size condition applies too. The minimum cacheable prompt length for Opus 5.5 is 512 tokens, so a full rulebook qualifies while a two-line instruction would be too short.